**Plugin marketplace list: sort order, page size, filters?**

`GET /v1/organizations/plugin_marketplaces` in the Claude Enterprise Plugins API orders results by `created_at` descending, so the newest marketplace comes first. The `limit` parameter accepts values from 1 to 1,000.

Two filters exist. `owner_type` takes `organization` or `user`, and it matters because the unfiltered list mixes members' personal marketplaces with the ones the organization owns. `source` narrows the list by where the content comes from: a marketplace's source is `manual`, `github`, `gitlab`, or `public_git`.

This Python SDK call returns only personal marketplaces:

```python
client = anthropic.Anthropic()

personal = client.organization.plugin_marketplaces.list(owner_type="user")
```